**I'd like Claude to take a fix all the way to a GitHub pull request, but I'm nervous about it running unattended. What does the work in Managed Agents, and can I step in?**

The GitHub MCP server is the piece that supports pull request work in Claude Managed Agents (beta). When the agent declares that server, it can create branches, commit changes and push them.

You aren't locked out while that happens. The session event stream lets you follow what the agent is doing and steer it as it opens the pull request. On the permissions side, creating pull requests requires a GitHub token with the `repo` scope. Prefer a fine-grained personal access token with the minimum required permissions, and avoid tokens with broad access to your GitHub account.